# Decision guide: which main model and advisor to pair in Claude Code

In Claude Code, the main model does the work and the advisor is a second model that Claude consults at decision points. The advisor is deprecated, and Anthropic recommends choosing a single strong model with `/model`. If you still use it, any accepted pairing works, meaning that the advisor ranks at or above the main model. Choose by what the task needs.

* **Routine work with a few hard calls:** Sonnet main with an Opus advisor. Sonnet handles the routine turns and escalates planning, ambiguous failures and completion checks.
* **Fable's judgment without running Fable on every turn:** Sonnet main with a Fable advisor, which requires Fable access.
* **A lower-cost second opinion:** Sonnet main with a Sonnet advisor, for catching routine oversights.
* **The lowest-cost main model with strong planning:** Haiku main with an Opus advisor. Expect to pay more than for Haiku alone and less than for moving the main model to Sonnet or Opus.
* **High stakes, where an independent check outweighs cost:** Opus main with an Opus advisor, so that a second Opus reviews the first.
* **Maximum capability:** Fable main with a Fable advisor, when Fable is available to you.

Confirm your Claude Code version before you commit to a pairing:

| Model and role | Minimum Claude Code version |
| - | - |
| Fable 5.1 | v2.1.257 |
| Sonnet 5.5 advising an Opus 4.7 or Opus 4.8 main model | v2.1.287 |
| Haiku 5.5 as main model or advisor | v2.1.293 |
| Fable 5.2 | v2.1.321 |

On Claude Platform on AWS or Claude Models on Google Cloud (Anthropic managed), the advisor itself needs v2.1.300 or later.